**Q: Honestly, I've been staring at empty description fields for ages. I have a working function for tool use with Claude on Amazon Bedrock, but I can't word what it does. Any way out?**

A: Let Claude draft them. When you are stuck, paste your function into Claude and ask it to write the descriptions for you. This applies both to the description of the tool as a whole and to the descriptions of each property in the JSON schema, the structure that tells Claude which arguments your function expects. The target is the same as when you write them yourself: a tool description of 3-4 sentences that explains what the tool does, when to use it and what it returns, plus very detailed descriptions for each property.